An events site uses Claude to turn venue emails into records with a date, a place and a price. The system prompt asks for JSON, and the developer has wrapped the call in cleanup code and retries for replies that don't match the database's fields.

Structured outputs is the Claude feature that replaces this. It gives guaranteed, schema-validated JSON output: the developer provides a schema, which is a description of the JSON's required shape, and the response follows it. In the Messages API, the related request parameter is `output_config.format`.

Starting the reply by hand with a prefill, an `assistant` message placed last in `messages`, doesn't combine with it. On Claude 4.5 and earlier models, a prefill together with `output_config.format` returns a 400 error, and all other models return a 400 error for any prefill. The events site should end `messages` with a `user` message.